`POST https://api.anthropic.com/v1/vaults/{vault_id}/credentials` creates a `wag` credential for workload authorization grants, the by-request Claude Managed Agents beta on the Claude API. This cURL example uses a token from `ant` CLI sign-in, though any supported credential works in that header. Replace the vault ID, server URL and scope with your own.

```bash
curl --fail-with-body -sS \
  https://api.anthropic.com/v1/vaults/vlt_011CZkZDLs7fYzm1hXNPeRjv/credentials \
  -H "Authorization: Bearer $(ant auth print-credentials --access-token)" \
  -H "anthropic-version: 2026-10-21" \
  -H "anthropic-beta: managed-agents-2026-04-01" \
  -H "content-type: application/json" \
  -d '{
    "display_name": "Tickets",
    "auth": {
      "type": "wag",
      "mcp_server_url": "https://mcp.example.com/mcp",
      "scope": "tickets:read"
    }
  }'
```